**I can't find a switch in my Scalekit workspace to let customers' identity providers govern access to our MCP server. What am I missing?**

Scalekit turns this on for you on request. The feature is Cross App Access (XAA), through which Scalekit accepts ID-JAGs for the MCP Enterprise-Managed Authorization extension. An ID-JAG (Identity Assertion JWT Authorization Grant) is a token issued by an enterprise identity provider, which the MCP client exchanges for an access token.

The support is in early access and is on Scalekit's Enterprise plan. Scalekit enables XAA per workspace, so ask for it for each workspace that needs it. Accepting is the role documented for Scalekit. Issuing isn't recorded, which does not by itself mean it is unsupported.